**Q: What's the difference between `ConfigChange` and `FileChanged` in Claude Code? I want to react when a particular file in my repo gets modified.**

For a file of your choosing, use `FileChanged`. This hook event fires when a watched file changes on disk, and the hook's `matcher` field specifies which filenames to watch. That differs from an event such as `PreToolUse`, where the matcher narrows by tool, as in `"matcher": "Bash"`.

`ConfigChange` has a narrower subject: it fires when a configuration file changes during a session. Pick `ConfigChange` to notice configuration edits while Claude Code is running, and pick `FileChanged` when you want to name the files yourself.